**Q: Walk me through a run of the prior-auth-review-skill. And if I get pulled away halfway, is my work lost?**

When invoked, the `prior-auth-review-skill` in anthropics/healthcare first checks for an incomplete prior authorization (PA) request and auto-resumes it if one is found. It then collects the PA request details, runs Subskill 1 (Intake & Assessment), runs Subskill 2 (Decision & Notification), and outputs the authorization decision package.

Progress is saved in waypoint files, one for each stage:

```
waypoints/
├── assessment.json          # Subskill 1 output (consolidated)
└── decision.json           # Subskill 2 output (final decision)
```

The file `waypoints/assessment.json` holds the consolidated assessment from the first stage, and `waypoints/decision.json` holds the final decision from the second.